**`SESSION-FILE-CLEARED: next run reviews cold`**

`scheduled_review.py`, the Claude Cookbook's Python Claude Agent SDK repository reviewer, prints this marker with exit code 1 when a resumed run fails with `subtype=error_during_execution`. The most common cause is a saved session that no longer resumes, usually because its transcript under `~/.claude/projects/` is gone. A transient connection failure lands here too, which trades one cold rebuild for self-healing. The marker needs no alert beyond the one for the failure itself. On the next cycle the reviewer starts without a saved session and rebuilds its baseline cold.